Problems that the delegated setup missed in any run fall outside Anthropic's evidence for delegating routine work with a long cost tail; the data covers only those answered correctly each time. Cost alone is thus not enough to judge such a workload on the Claude Platform. Test how often the answers are right, alongside what they cost, before moving these tasks to a frontier model that dispatches to cheaper workers, which is the orchestrator strategy.